A content lead for a retailer selling in several Spanish-speaking countries keeps hearing the same complaint: the company's chatbot sounds like it comes from nowhere in particular. BrainLogic treated this problem as central when it built Zapia, its AI assistant for Latin American consumers on messaging apps. Localization, meaning adapting to each country's language and customs, was a crucial requirement. Anthropic's case study says other large language models could hold general conversations but lacked Claude's nuanced understanding of Latin American cultures, dialects and commerce norms. BrainLogic's CTO, Nicolás Loeff, put it this way: "Claude understands the particularities of each region and speaks differently to a user in Uruguay versus Colombia."